A game tester, Adaeze, has a level where a character only crouches through a tunnel while one key stays pressed for several seconds. A quick tap will not do, so she looks for a way to describe a sustained press.

The computer toolset of the Claude beta Messages API includes `hold_key`, whose input type is `BetaComputerHoldKeyInput`. It holds down a key or key combination for a specified duration, and it uses the same key syntax as the toolset's `key` action. Two fields define it: `text`, the key or key combination to hold, and `duration`, the time to hold it in seconds.

```json
{"text": "ctrl", "duration": 8}
```

`duration` has a maximum of 300. Adaeze's eight-second tunnel fits easily, but an endurance check that keeps a key down for ten minutes would exceed what a single `hold_key` input allows.